One runbook is supposed to serve two sister companies: a textile mill that calls Claude on Claude Platform and a dye works on Claude Models on Google Cloud (Anthropic managed). Its author wrote a shared step, "pick who the organization serves," and the dye works engineer can't find that screen.

The step differs by platform in Enterprise Frontier Safeguards (EFS) setup, which is in beta. On Claude Platform, the prompts in the Verification Portal, Anthropic's site for applying to programs, ask whether each organization is **Internal use** or **Customer use**, and the company can't reverse **Customer use** itself. On Claude Models on Google Cloud (Anthropic managed), and likewise on Claude Platform on AWS, the portal never asks. The dye works has to request the setting from its account team or Anthropic support.